**Setting up `claude-opus-5-5-fast`**

The `claude-opus-5-5-fast` model gives self-hosted Claude Managed Agents fast mode for Claude Opus 5.5 on Microsoft Foundry (`foundry`), at a cost above the standard price. Deploy it in Microsoft Foundry under exactly that name. Next, list its ID in the YAML settings file and apply the change:

```yaml
models:
  settings:
    claude-opus-5-5-fast: {}
```

Finally, point each agent's model at `claude-opus-5-5-fast` and omit the `speed` field (`Speed` in C# and Go).